Hamid is writing a log viewer for a research agent built with the TypeScript Agent SDK. It crashes whenever a lookup of one work item comes back empty, and he also needs to label the calls that fetch everything at once.

Two tools are involved. `TaskGet` takes a `taskId` and returns full details for that task, or `null` when the ID is not found, which is the case his viewer must handle. `TaskList` takes an empty input and returns a snapshot of all tasks in the current list.

```typescript
type TaskGetInput = { taskId: string };
type TaskListInput = {};
```

Both tools are available by default only on Claude Opus 4.7, Claude Sonnet 4.6, Claude Haiku 4.5 and earlier models in Claude Code v2.1.268 and later (SDK v0.3.268 onward). Other models need an opt-in, and `CLAUDE_CODE_ENABLE_TASKS=0` swaps the Task tools for `TodoWrite`.